**Q: We've allowed the Claude Desktop package family name in our application control policy. That's everything, right?**

Not necessarily. Claude Desktop on Windows also uses an agent helper, `claude.exe`, a separate Anthropic-signed executable that runs Chat conversations, Cowork tasks, and Code sessions. With the standard installer it is downloaded to each user's profile instead of living inside the package. If your devices are subject to AppLocker executable rules, App Control for Business, or endpoint security software with path-based rules, allow the helper by publisher in addition to the package. Include both in your policy before rolling out Claude Desktop for Claude for Government.